**The droplinked plugin for Claude**

droplinked is a plugin listed in the Claude marketplace on claude.com. Its listing describes its purpose in two sentences: "Discover and verify products across droplinked's KYB-attested merchant network. Read-only agentic-commerce discovery."

The first sentence names two activities, discovering products and verifying them, and sets their scope. That scope is droplinked's own merchant network, which the listing calls KYB-attested. The second sentence classifies the plugin as agentic-commerce discovery and qualifies it as read-only.

A tool, in this setting, is a named operation that the plugin makes available once it has been added to Claude. droplinked supplies seven of them, listed in this order:

1. `find_inventory`
2. `find_merchant`
3. `get_feed`
4. `find_affiliate_programs`
5. `verify_brand_attestation`
6. `get_brand_attestation_status`
7. `get_trust_fabric_stats`

Every name opens with one of three verbs. Three tools begin with `find_`, three begin with `get_`, and one begins with `verify_`. Two of the seven, `verify_brand_attestation` and `get_brand_attestation_status`, share the phrase "brand attestation" in their names. The marketplace page for droplinked carries an "Add to Claude" link, which opens in a new tab.